**Where Claude Sonnet 5.5's between-tool notes appear in a response**

During an agentic turn, Claude Sonnet 5.5 pauses between tool calls to tell the user about its latest finding and its next step. A developer looking for those notes in a Claude API response has to check two block types. Brief remarks of one or two sentences are delivered as `text` content blocks. Anything longer is carried in a `thinking` block, and blocks used this way are called progress-update `thinking` blocks.